**Adding or dropping a browser or computer toolset**

To give a conversation a browser toolset or a computer toolset it didn't start with, or to take one away, the Anthropic TypeScript SDK leaves two paths. One is creating a fresh `BetaToolRunner`. The other is calling `setMessagesParams()`, provided the run uses `thread: false`, which sends the whole history with every request; a `tools` change made that way misses the prompt cache. Runnable toolsets like these are outside what `addTools()` and `removeTools()` (beta `inline-tools-2026-09-15`) can handle.